When failed tasks can be identified, a Claude Platform workload need not run entirely at `high` effort. Giving just the failures a second attempt at a higher level saved about 40% against all-`high` in Anthropic's tests and matched or slightly beat its pass rate. This is the re-run failures lever. It builds on lowering effort, which alone risks up to 34 points (task- and model-dependent; 3.3 on one research agent) while running faster and saving, on long coding tasks, about 30% to 52% at `medium` and about two thirds at `low`.